**Respond in channels** is a single switch that a Team plan organization can have in its Claude Tag settings. An organization with this switch has no **Claude Tag version** controls, the setting that other organizations use to move Slack workspaces and channels from Legacy to New. For such an organization, there is nothing to migrate from the earlier Claude in Slack.